**Meeting defaults in the Zoom plugin's `provisionUserWithMeeting`**

`provisionUserWithMeeting`, the Zoom plugin example that creates a Zoom user and then a meeting for them, supplies its own fallbacks for missing meeting details. The topic becomes "<first name>'s Meeting", the start time is one hour from now as an ISO string, the duration is 60 and the timezone is 'America/Los_Angeles'. The plugin is in Anthropic's knowledge-work-plugins repository, and the defaults appear in the call to its meeting helper:

```javascript
const meeting = await createMeetingForUser(user.id, {
  topic: meetingInfo.topic || `${user.first_name}'s Meeting`,
  type: 2,
  startTime: meetingInfo.startTime || new Date(Date.now() + 3600000).toISOString(),
  duration: meetingInfo.duration || 60,
  timezone: meetingInfo.timezone || 'America/Los_Angeles'
}, accessToken);
```